**Who needs which role: a permissions map for Claude CMEK on Google Cloud KMS**

Setting up a customer-managed encryption key (CMEK) for Claude with Google Cloud KMS involves three kinds of identity: an administrator on the Claude side, an administrator in Google Cloud, and Anthropic's own service account.

| Identity | Where | Role |
|---|---|---|
| Claude administrator | Claude Platform | Organization Admin |
| Claude administrator | Claude Enterprise | Owner or Primary Owner |
| Claude administrator | Claude Models on Google Cloud (Anthropic managed) | `roles/claude.admin` IAM role |
| Key administrator | Google Cloud | `roles/cloudkms.admin` or equivalent |
| Anthropic's service account | The key | `roles/cloudkms.cryptoKeyEncrypterDecrypter` and `roles/cloudkms.viewer` |

Each Claude-side role comes with a condition. On Claude Platform, the organization needs a workspace that retains data. A new workspace is ideal, since data that already exists stays under Anthropic's key. On Claude Enterprise, the Owner or Primary Owner should know which features turn off or change. Claude Models on Google Cloud (Anthropic managed) inherits the Claude Platform requirements and the ones common to all products, with `roles/claude.admin` replacing Organization Admin, and its administrator opens the Claude Console from Google Cloud.

The key administrator must be able to create key rings and keys and to set IAM policy on them. The Cloud KMS API has to be turned on. Cloud KMS Data Access audit logs, both Data Read and Data Write, also need turning on, because they start out off and Cloud Logging relies on them to record Anthropic's use of the key.

The last row refers to exactly one address:

```text
anthropic-cmek-client-us@gcp-anthropic-cmek-clients.iam.gserviceaccount.com
```

Both roles go to this account, scoped to the key. An address that someone sends by email or chat is never a substitute.